For Claude to edit an image that a user shares in Cowork, it needs the real file to work on. Claude Desktop supplied that on 2026-08-04 with version 1.25927.0: any image pasted or attached in a Cowork session was from then on added to the session's uploads folder, where Claude is able to open and change it.